The connection opens fine, yet nothing ever arrives. A QA tester at a recruiting firm has spent the morning clicking around in Zoom, expecting messages to appear in the app she is testing, and the screen stays empty.

For a Zoom WebSocket connection that receives no events, the WebSockets troubleshooting guide in the partner-built Zoom plugin for Claude, part of Anthropic's knowledge-work-plugins repository, names two common causes.

One is a mismatch: the subscribed event topics, meaning the kinds of events the subscription asked for, don't match what is being tested. Her clicks may be producing events that the subscription never requested.

The other concerns setup: the app or the subscription is not enabled, or not deployed as the account settings require. She should therefore compare her test actions against the subscribed topics, then check the app and subscription status against her account's requirements.